Comparisons and deep dives on crypto subjects have a designated component in the Blockworks plugin from the Claude plugin marketplace. It acts as a crypto research analyst, taking questions with several parts about markets, protocols and assets and answering them from Blockworks datasets and Blockworks documents. The name under which the plugin lists this analyst is `crypto-analyst`.